A successful budget update does not prove that the sandbox came up. In a Claude Managed Agents session on Amazon Bedrock that holds an `s3_mount` or `s3_object` resource, resuming budget-stopped work with a `budget` change (beta Update Session, `POST /anthropic/v1/sessions/{session_id}`) launches the sandbox when none is running, yet a failed launch does not fail the request. Problems such as a mount that failed, a copy that failed or a `working_directory` that could not be created, and possibly other causes, are reported to the client through `session.error` events.